An accounts payable clerk has a fresh spreadsheet of unnamed wallets. She recognizes her company's hosting supplier and a trading venue among them, and she wants those names to end up in the company's address book.

Her file came from the `tres-export-3rd-party-contacts` skill in the TRES Finance plugin for Claude Code, which leaves the labeling to the user. The remaining steps happen on the "Contacts" tab:

1. Fill in the Contact Name for each address she recognizes.
2. Optionally add a Contact Tag, for example `Exchange`, `Vendor` or `Treasury`.
3. Use the contacts import skill to upload the sheet back into TRES.

The export skill only extracts addresses and builds the workbook, so uploading is the job of that separate skill. The "Contacts" sheet already matches the TRES contacts import template exactly.